**Q: My plan is one workspace named "internal" and one named "customers", both under our single Claude organization. That keeps things separate enough for EFS, right?**

It doesn't. For a company that offers Enterprise Frontier Safeguards (EFS) to its customers on Claude Platform, the boundary has to be drawn between organizations, not between workspaces. Your customers' traffic belongs in one organization, and your company's own internal use of Claude belongs in a second one. Two workspaces under a shared organization fall short of the requirement. The EFS card's setup steps in the Verification Portal (portal.anthropic.com) can create or link the internal organization for you, but that link can't be undone.